Instructions in a Claude Code setup can carry prompting patterns that were written with older models in mind. To find them across CLAUDE.md files, skills, agents and commands, Claude Code gained an audit in release 2.1.283 (September 25, 2026). You run it by typing `/checkup prompt-audit` or its equivalent, `/doctor prompt-audit`.